**Q: My dependency notes list Anthropic's TypeScript SDK as MIT-licensed. I wrote them a while back. Is that still accurate?**

Only in part. The Anthropic SDK for TypeScript (`@anthropic-ai/sdk`) is licensed under the Apache License, Version 2.0, having changed from the MIT License. Two things remain under the MIT License:

- versions of the SDK released before the change
- third-party contributions merged before the change

Your note therefore still holds if you use a version that was released before the switch. For a version released after it, record the Apache License, Version 2.0 as the project's license, and add that third-party contributions merged before the change stay under MIT.